# Errata for an internal wiki article on self-hosted sandboxes

Four statements in our draft about Claude Managed Agents (beta) were wrong. A self-hosted sandbox runs an agent's tool calls on our machines through a process called an environment worker.

**Draft:** "Self-hosted sandboxes are the same thing as self-hosted Claude Managed Agents."
**Correction:** These are two offerings. With self-hosted sandboxes, only the sandbox sits on our infrastructure and Anthropic continues to run the agent. Self-hosted Claude Managed Agents places the entire service on the customer's infrastructure. Managed Agents is not eligible for zero data retention (ZDR), and the one exception is self-hosted Managed Agents under Legacy ZDR. Sessions are stateful resources whose transcripts remain until someone deletes them.

**Draft:** "Our worker host is the permanent home of skills and memory stores."
**Correction:** Anthropic stores both. The worker downloads them on claiming a session, and the sandbox holds a copy for that session.

**Draft:** "The create call returns the environment key."
**Correction:** The call creates the environment and gives us its ID:

```python
client = anthropic.Anthropic()

environment = client.beta.environments.create(
    name="self-hosted", config={"type": "self_hosted"}
)
print(environment.id)
```

The Environments page of the Claude Console does the same job when you select **Self-hosted** under **Hosting**. Either way, the key (`sk-ant-oat01-...`) that authenticates the worker to its queue has one origin: the **Generate environment key** button in the Console. Such keys do not work for Managed Agents used through a cloud platform, where the worker presents that platform's credentials.

**Draft:** "Upgrade Bash with Homebrew and a Mac worker will use it."
**Correction:** On macOS, the bash tool of the `ant` worker runs the system Bash 3.2 at `/bin/bash` regardless. A macOS host also has to be prepared before it can use memory stores.